**The `tools/list` request in MCP**

`tools/list` is the JSON-RPC method that a Model Context Protocol (MCP) client sends to discover a server's available tools. In version 2026-07-28 it supports pagination and caching. The request below omits the `_meta` metadata for brevity, though real requests MUST include its required fields:

```json
{
  "jsonrpc": "2.0",
  "id": 1,
  "method": "tools/list",
  "params": {
    "cursor": "optional-cursor-value"
  }
}
```

The specification's example result holds `"resultType": "complete"`, a `tools` array, `"nextCursor": "next-page-cursor"`, `"ttlMs": 300000` and `"cacheScope": "public"`.